# mcpdo daemon stop and the daemon's lifetime

`mcpdo daemon stop` shuts down `mcpdod`, the background daemon of the MCP Inspector's mcpdo tool (v2). Sending the process `SIGINT` or `SIGTERM` stops it too. The daemon also exits by itself about 60 seconds after its last connection closes. It has no maximum lifetime, so it stays up for as long as any connection is open. To find a stray daemon, search for its process title:

```bash
pgrep mcpdod
```